**Trying to reconcile the DeepResearch Bench II caching chart with the November cost figures. Same runs?**

**Answer:** They are different runs. The caching chart and the effort chart in Anthropic's guide to optimizing Claude Platform cost and intelligence show DeepResearch Bench II runs from October 22, 2026. The reported scores and per-task costs come from November 3, 2026. The October runs covered Claude Fable 5.1, Claude Opus 5.5, and Claude Sonnet 5.5 at the same effort levels as in November: Fable 5.1 at `low`, `medium`, and `high`, Opus 5.5 at `medium`, and Sonnet 5.5 at `high`.

The no-caching cost is a re-pricing: Anthropic took the October requests and charged every input token at the uncached rate. The evaluation harness set the prompt caching breakpoints in those runs.